How many client objects should a Ruby program create to talk to the Claude API? In most settings, the recommended answer is one for the whole application. The reason lies in how the Anthropic Ruby SDK manages connections: each new instance comes with an HTTP connection pool that is not shared with other instances and holds 99 connections by default. Calling `Anthropic::Client.new` again for every message would set up a fresh pool each time, while one reused `Anthropic::Client` keeps a single pool.